Kolena's connector for Claude, which codifies repeated document reviews into Kolena Agents, handles prompts with four tools:

```
kolena_create_prompt
kolena_update_prompt
kolena_delete_prompt
kolena_run_prompts
```

Their names indicate creating, updating, deleting and running prompts. Among the connector's 20 tools, `kolena_delete_prompt` is the only delete tool.